**Q: The citations in the ramp research exercise have already been checked, haven't they? It's a training exercise, after all.**

They have not been checked, and that is deliberate. In the third practice exercise of the ramp skill in Anthropic's legal-clinic plugin (anthropics/claude-for-legal), the student runs:

```
/research-start "habitability defense to eviction in [state]"
```

The result is a roadmap of statutes, case law areas and search terms. The script then has Claude say: "None of those citations are verified. That's on purpose." The student picks one statute from the roadmap and explains how they would verify that it is current and that it applies. The lesson the skill intends is that `/research-start` is a starting place, not a citation, and the student still does the research.